**An unrestricted profile with matching timestamps**

A status of `"unrestricted"`, an empty list of enforcement actions, and creation and modification times that both read `2026-03-15T10:00:00Z`: these values describe the freshly registered end customer in Anthropic's sample for the Claude API. They appear as `"enforcement_status": "unrestricted"`, `"enforcement_actions": []`, `created_at` and `updated_at` on the user profile object. The sample is the 200 response of Create User Profile, which a platform calls with a POST to `/v1/user_profiles`.